**I assumed calling `countTokens` first was how you get the discount on Claude API requests. Isn't it part of caching?**

They're separate techniques in the Claude API TypeScript SDK, with different goals. Token counting, `client.messages.countTokens`, estimates the input cost before a request is made: you read `input_tokens` and multiply by the input rate, which is $0.000004 per token for `claude-opus-5-6`. It tells you a price without changing it. Prompt caching is what lowers the price of repeated context, and you turn it on with `cache_control: { type: "ephemeral" }` on `client.messages.create`. The first request costs full price, and later ones pay less for the cached portion, at a rate that differs by model. Choose counting to know the cost ahead of time and caching to pay less for context you resend.